**Q: I'm planning an extraction step where the model must always call my `save_invoice` tool. Can I guarantee that on Claude Fable 5.2 through `tool_choice`?**

You can't do it that way. Making the model call a tool is known as forced tool use, and Claude Fable 5.2 (`claude-fable-5-2`) doesn't accept it. Two `tool_choice` types count as forced tool use, `any` and `tool`, and a request that uses either one comes back with a 400 error.

Swapping one type for the other therefore won't rescue the design, because both are rejected. Build the `save_invoice` step without those two types. If you're reusing request code written for a different model, search it for `tool_choice` and remove any `any` or `tool` setting before you point it at Claude Fable 5.2.